**Q: I'm new to our security team and still finding my feet. If we hook Miggo up to Claude, am I right that I can just ask in plain language, say about what we should fix first?**

Yes, that matches how Miggo's listing in the Claude marketplace describes the extension, which is an MCP server that connects Claude to your Miggo security environment. The listing says you can use natural language for four purposes: assessing risk, investigating threats, onboarding security teams and prioritizing remediation. Deciding what to fix first falls under that last purpose, and onboarding security teams is close to your own situation. The listing states that these uses apply "across your entire environment."